**Capacity math check, please.** *I have 300 requests per minute in my notes for Claude Managed Agents, and I've been throttling every call, status lookups included, to that figure. Too conservative?*

For the lookups, yes. The 300 requests per minute figure is the limit for create endpoints in Claude Managed Agents (beta), such as creating agents, sessions and environments. Read endpoints, such as retrieve, list and stream, have their own limit of 1,200 requests per minute, which is four times as high. At the full create rate, that works out to four reads for each create. Both numbers are for the organization as a whole, so other services in your organization use the same allowances. Organization-level spend limits and usage-tier rate limits apply in addition to these two.